**No error, yet the outcome goes unmentioned**

An application delivers a slow tool's output, the request succeeds, and Claude calls `wait` without reporting anything. One thing to inspect is the turn stored just before that output. If its `content` has zero blocks, the Claude API accepted it, but it should have been omitted from `messages`. Async tool loops that append each turn automatically need a check for this empty response.